**Starting a Claude Code subagent with domain knowledge already loaded**

A subagent that implements API endpoints may need the team's conventions from its first step, without spending execution time discovering the skills that hold them. Claude Code can place the complete text of chosen skills into the subagent's context when it starts. Name them in a YAML list under `skills` in the subagent's frontmatter:

```yaml
skills:
  - api-conventions
  - error-handling-patterns
```

Only the first 32 distinct names in that list are preloaded.